**Users double-click Send in our chat app, so the same turn goes out twice a moment apart. How does a message thread react?**

While the first continue request is still running, a second one from the same response `id` is refused with a 400 error and the code `thread_continue_in_flight`. This applies to message threads on the Claude API, a beta feature (header `message-threads-2026-08-12`) where each turn names the previous response in `previous_message_id`. The request that's still running is usually your own earlier attempt, as it is here.

You have two ways forward. Let the first request finish and build the next turn on the `id` that it returns, or replay by sending the full conversation in a new create request.